**Design note: one request body for Claude token counting on four clouds**

Our service counts prompt tokens through Claude's beta `count_tokens` endpoint, which measures a Message without creating it. It targets Amazon Bedrock, Claude Platform on AWS, Google Cloud (Anthropic managed) and Microsoft Foundry, so the design separates what these platforms share from what they do not.

*Shared.* The JSON body has one shape on all four: `messages`, `model`, a `system` array of `{"type": "text", "text": ...}` blocks, `"thinking": {"type": "adaptive"}`, and `tools` entries with `name` and `input_schema`. A single builder produces it. Two headers are common as well, `Content-Type: application/json` and `anthropic-version: 2026-10-21`.

*Per platform.* The URL, the credentials and the model string come from an adapter. The builder receives the model ID as an argument because Amazon Bedrock spells it `anthropic.claude-opus-5-5`, while the other three use `claude-opus-5-5`.

Microsoft Foundry makes a compact sample adapter, since it contributes only a resource-specific host and an `api-key` header:

```bash
curl https://$ANTHROPIC_FOUNDRY_RESOURCE.services.ai.azure.com/anthropic/v1/messages/count_tokens \
    -H 'Content-Type: application/json' \
    -H 'anthropic-version: 2026-10-21' \
    -H "api-key: $ANTHROPIC_FOUNDRY_API_KEY" \
    -d '{
          "messages": [{"content": "Hello, world", "role": "user"}],
          "model": "claude-opus-5-5",
          "system": [{"text": "Today'\''s date is 2024-06-01.", "type": "text"}],
          "thinking": {"type": "adaptive"},
          "tools": [{
            "input_schema": {
              "type": "object",
              "properties": {"location": {"type": "string"}},
              "required": ["location"]
            },
            "name": "name"
          }]
        }'
```

*Out of scope.* Google Cloud (Google managed) does not fit the shared layer unchanged, because its request puts `"anthropic_version": "2026-10-21"` in the body instead of sending the `anthropic-version` header.